The literal `default` is an accepted but deprecated value for the workspace setting in Workload Identity Federation on Claude Platform. Placed in the `workspace_id` field of the token exchange request, or in the `ANTHROPIC_WORKSPACE_ID` variable that the Anthropic SDK reads, it selects the organization's Default Workspace. The recommended replacement is the tagged ID of that same workspace.

```bash
# Deprecated
export ANTHROPIC_WORKSPACE_ID="default"

# Recommended: the Default Workspace's own ID
export ANTHROPIC_WORKSPACE_ID="wrkspc_..."
```